Reading or changing a single existing deployment in the Claude API's beta Deployments API starts with that deployment's ID, which goes into the URL in place of `{deployment_id}`. Retrieval is done with GET, under the name Get Deployment. Changes are sent with POST to the identical URL, under the name Update Deployment.

```http
# Get Deployment
GET /v1/deployments/{deployment_id}

# Update Deployment
POST /v1/deployments/{deployment_id}
```